The simulation code at Greta's engineering lab doesn't live in git. It ships as versioned tarballs, so she wrote a `checkout` hook that unpacks the right archive into the workspace for each Claude Code session on her own servers. The unpacked tree has no `.git`, which is exactly what the runner looks for once the hook has run.

The self-hosted runner, the process that executes cloud sessions on your hosts, performs a `.git` presence check after a `checkout` hook. For hooks that materialize a non-git source, `CLAUDE_RUNNER_SKIP_GIT_VERIFY` skips it:

```bash
export CLAUDE_RUNNER_SKIP_GIT_VERIFY=1
```

The variable is unset by default and is read only from the environment, so Greta adds it to the runner process rather than its command line. Self-hosted environments are in public beta on Team and Enterprise plans.